**How a checking script sees a command and says no**

Marek is writing a gatekeeper script for his Claude Code database helper. He doesn't know where the proposed command arrives or how to refuse it.

Claude Code passes hook input to hook commands as JSON via stdin. A `PreToolUse` hook, which runs before a subagent's tool call, blocks that call by exiting with code 2 and otherwise exits 0.

```bash
#!/bin/bash
INPUT=$(cat)

COMMAND=$(echo "$INPUT" | jq -er '.tool_input.command // ""') || { echo "Blocked: can't read hook input" >&2; exit 2; }

if echo "$COMMAND" | grep -iE '\b(INSERT|UPDATE|DELETE|DROP|CREATE|ALTER|TRUNCATE)\b' > /dev/null; then
  echo "Blocked: Only SELECT queries are allowed" >&2
  exit 2
fi

exit 0
```

The script exits 2 if `jq` can't read the input, while a missing command becomes an empty string and isn't blocked. Matching is case-insensitive, and the message goes to stderr. Writes without these keywords pass, so Marek also uses a read-only database user.